**A startup warning when the Claude Code sandbox lacks dependencies**

Missing dependencies once caused Claude Code to drop its sandbox without telling the user, even though the sandbox had been requested in settings. This was treated as a security bug and fixed on March 17, 2026 in release 2.1.78. After the fix, Claude Code displayed a visible warning at startup whenever dependencies were missing while `sandbox.enabled: true` was set.